**Running your own alert script with desktop notifications off**

You can silence Claude Code's desktop alerts and still have a script run whenever a notification is sent. Setting `preferredNotifChannel` to `notifications_disabled` affects the way you're alerted, not whether a hook (a handler that Claude Code executes automatically) runs. To react to one kind of notification, put its type, such as `idle_prompt`, in the matcher; to react to all kinds, provide no matcher. The hook event to register for is `Notification`.